# What `ant apply` Leaves Alone Until You Ask

`ant apply` (`ant` CLI 1.30.0 or later) reconciles Claude API resources with the files that declare them, using the lockfile `claude-lock.json` to remember which file owns which resource. Several actions happen only on request.

Resources without a file stay alive. Deleting `agents/summarizer.md` produces a warning while the agent remains. `--prune` removes whatever the lockfile lists but no file declares: a skill is deleted, and other resources are archived.

Outside changes are not overwritten. When a resource was edited, archived or deleted somewhere else, such as the Claude Console, the command exits with `refusing to apply`. `--force` proceeds anyway, overwriting the edit or creating a replacement. It overwrites every such change, so check first that nobody made others. Pausing or unpausing a deployment counts as an outside edit, and `--force` doesn't unpause it.

Remote skills don't move. A skill referenced as `https://github.com/<owner>/<repo>/tree/<branch>/<dir>` stays at the commit recorded in the lockfile, even when the branch gains new commits. `--upgrade` resolves the URL again.

Untracked files are skipped by a bare non-interactive run. `ant apply --yes` with no path covers only files that the lockfile already tracks. The post-merge CI command on the default branch therefore names the project directory, so that newly added files are created:

```bash
ant apply --yes .
```

Some detail is also left out of the plan. Adding `-v` or `--verbose` shows the unchanged resources and full field values.

| Left alone by default | Request it with |
| --- | --- |
| Undeclared resources | `--prune` |
| Outside changes | `--force` |
| GitHub skill pins | `--upgrade` |
| New files under `--yes` | a path such as `.` |
| Unchanged resources in the plan | `--verbose` |